**A colleague's voice call with Claude ended on a vague error, with none of our deny text. Bug in my server?**

That's expected behavior. When your AI security server denies a request in voice mode through Inference hooks (Claude Enterprise), the voice call usually ends with a general error message, and the deny reason you supplied isn't shown.

Voice has a coverage gap as well. Prompts and tool calls in voice mode are sent to your endpoint, but a small share of tool calls isn't. For that reason, Inference hooks shouldn't be your only control for voice.